The builder of a property-management assistant pastes every procedure, from lease renewals to repair scheduling, into one long system prompt. Agent Skills offer a different arrangement. Each Skill is a directory with a `SKILL.md` file whose YAML frontmatter holds a `name` and a `description`, and Skills run in a code execution environment that provides filesystem access, bash commands, and code execution.

Loading happens in stages. At startup, the name and description from the frontmatter of all Skills go into the system prompt. The rest waits on the filesystem, and Claude uses bash Read tools to open `SKILL.md` and other files when they are needed. The developer can split the procedures into one Skill for leases and another for repairs. Only the two names and descriptions are pre-loaded, and each set of instructions is read when it becomes relevant.